Kenji set several Claude Code agents to work on a market report, and the one named researcher sat idle while the others moved on. Nothing in his terminal flagged a problem.

In a Claude Code agent team, messages travel through mailbox files, and a failed write means the recipient gets nothing. The error appears in the sending agent's tool result, not as a terminal banner:

```text
Failed to write to researcher's inbox — nothing was sent. Try again, or message the lead.
```

The wording tells Claude to try again, so Kenji should look at the sender's tool result to see what happened. His version matters too. Before v2.1.224, Claude Code reported the message as sent even when the write failed, so on those releases a success report did not prove delivery.